**I assumed deletes get their own rate-limit bucket, separate from creates and updates. Is that how removing plugin installation settings works?**

It isn't. The Remove Plugin Installation Setting endpoint (`DELETE /v1/organizations/plugins/{plugin_id}/installation_settings/{target}`) has a limit of 60 requests per minute per organization, and that limit is shared by every Claude Plugins API request that creates, changes, or deletes something. If another job in your organization is making such writes, those requests count against the same 60 per minute as your removals, so plan the combined rate. Separately, installation-setting writes for a single Plugin should be sent one at a time, since simultaneous ones can be answered with `503`. The Plugins API is available to Claude Enterprise organizations only, excluding those with HIPAA readiness enabled.